`cache_control` in the Claude API marks prompt content for prompt caching, which stores context so later requests can reuse it. The first request that carries the marker only creates the cache; reading begins with the requests that follow. In the Claude Cookbook's multi-turn example from August 14, 2024, run on `claude-sonnet-4-5` with Pride and Prejudice in the system prompt, turn 1 read 0 tokens from the cache and wrote 187,360 tokens to it. The run reported 0.0% of that turn's input prompt as cached.